Rosa runs marketing for a chain of bakeries and tried an AI design tool for her seasonal campaigns. Before relying on it every week, she wants to know whether it will keep her brand's look from one project to the next.

Anthropic's article "Claude Design now stays on brand for daily work" announced four changes to Claude Design that bear on her question. It now sticks to a user's design system, meaning the components and standards a brand builds with, across projects. It works fluidly with Claude Code, it lets users edit directly on the canvas, and it connects to more of the tools people already use.

The same announcement told her where to look for it: Claude Design got a new home in the sidebar of the Claude desktop app. The product page is https://claude.com/product/design.